**Default classifier model: sessions that can differ from Sonnet 5**

The classifier model in Claude Code auto mode, which reviews actions instead of you, is Claude Sonnet 5 by default. Some sessions can use another model. These cases are among them, and the first match applies:

1. The session has an Anthropic-configured classifier model: that model is used, and the debug log shows which.
2. The session runs on Claude Sonnet 4.6: Sonnet 4.6 is used.
3. `ANTHROPIC_DEFAULT_SONNET_MODEL` is set: the model in that variable is used, except that Sonnet 5.5 or later, or Opus 5.5 or later, gives Sonnet 5.